# Decision guide: alias or edit imports when upgrading to `anthropic` Python SDK 1.x

The `anthropic` Python SDK 1.x expects HTTP objects from `httpx2`, the maintained fork of `httpx`. You can either change imports in the affected modules or call `httpx2.alias_httpx()`, which makes `httpx` and `httpcore` imports resolve to `httpx2` and `httpcore2` throughout the process. Four questions settle the choice.

**Is the code a library?** Edit the imports. The alias is meant for applications only, and adding it to a library's import path for that library's users is ruled out.

**Does the application share HTTP objects?** When clients, transports or exception types are used both by the SDK and by other `httpx` code, prefer the alias over per-module edits.

**Does the application depend on tools that patch `httpx`?** Tracing and APM instrumentation and HTTP mocking fall in this group, and they also point to the alias. OpenTelemetry's `HTTPXClientInstrumentor`, Sentry's `httpx` integration, `respx`, `pytest-httpx` and `vcrpy` all continue to import without error after the upgrade, yet the SDK's requests no longer reach them. No loud failure tells you about the gap, so check for these tools deliberately.

**Do the tests only fake the transport?** A fake injected at the transport level needs nothing more than the import swap:

```python
import httpx2

def handler(request: httpx2.Request) -> httpx2.Response:
    ...

http_client = httpx2.Client(transport=httpx2.MockTransport(handler))
```

Here the handler takes an `httpx2.Request` and returns an `httpx2.Response`, and `alias_httpx()` is not required for it to work.